**`mail.port` in brief (self-hosted Managed Agents)**

`mail.port` is the setting for the mail server's port on a self-hosted Claude Managed Agents server, which sends risk detection emails about flagged sessions. Set it to `587`. A value of `465` is treated as a settings error and produces this text in the server log and in the output of the `check-mail` command:

```
mail.port: 465 is a port for TLS from the first byte
```

Replace `465` with `587`, then restart the server.